**Briefing: what enlarges a back-pay figure under the wage-hour-qa skill**

The wage-hour-qa skill in Anthropic's claude-for-legal repository (employment-legal plugin) guides Claude through back-pay calculations under the Fair Labor Standards Act (FLSA). Beyond the unpaid wages themselves, it directs attention to three factors that change the total.

**Liquidated damages.** Citing 29 U.S.C. §216(b), the skill states that liquidated damages equal the unpaid back-pay amount, which doubles it. An employer escapes them only by proving, to the court's satisfaction, that the violation was in good faith and based on reasonable grounds to believe it was not a violation (29 U.S.C. §260). Because that burden sits with the employer, the skill's default assumption is that liquidated damages apply.

**Lookback period.** The skill gives the statute of limitations under 29 U.S.C. §255(a) as 2 years, extended to 3 for willful violations. Claude is told to state the lookback explicitly. Unless the user has already established the willfulness posture, it is also told to compute both bookends.

**State law.** Many states, the skill notes, have a longer lookback, higher overtime multipliers such as daily overtime and double-time, and different regular-rate rules. Claude is to check state wage-and-hour law for the jurisdiction in question and flag where it compounds federal law (a higher cap) or replaces it (a different rate). California, New York, Massachusetts and Washington are named as the most frequent overlay hits.

**Missing inputs.** Two of these factors depend on facts the user has to supply. The skill lists four inputs whose absence means Claude should ask before computing: the willfulness posture, the state jurisdiction, the bonus breakdown, and whether straight time was paid for overtime hours. Its stated reason is that "a confident wrong number is the worst output this skill can produce."